**Proceed, Negotiate or Pass**

A vendor decision can go three ways: go ahead, bargain for better terms, or decline. Labelled Proceed, Negotiate and Pass, these are the options for the final call, which is stated together with its reasoning and followed by leverage points to bring to negotiation. The skill that closes its report this way is `/vendor-review` in Anthropic's Operations plugin (anthropics/knowledge-work-plugins), and its template writes the verdict line as:

```markdown
[Proceed / Negotiate / Pass] — [Reasoning]
```